The corporate-legal plugin's `cold-start-interview` skill, in Anthropic's claude-for-legal repository, tells Claude to verify legal facts that the user states during setup. When an answer includes a rule citation, statute number, case name, deadline, threshold, jurisdiction or registration number that Claude can sanity-check, the check comes before the value is written into the configuration. Conflicts are raised for confirmation with the tag `[premise flagged — verify]`. The skill's reason is that a wrong fact written into CLAUDE.md propagates into every future output.